**Q: If an Owner can re-enable Skills under the HIPAA configuration for Claude Code (local mode) and Cowork (local mode), that means skills fall under the BAA, right?**

No. Skills are available under that configuration but not covered under the organization's BAA.

Applying the HIPAA configuration, which the Primary Owner does, turns **Skills** off. An Owner can turn it back on in the "Policy" tab of Organization settings > Plugins & skills. With **Skills** on, the skills a member turns on in Claude are also available in that member's Cowork and Code tab sessions. An Owner deciding whether to enable the toggle should account for both points: the wider availability and the lack of BAA coverage.